**Agents and workflows (course module)**

"Agents and workflows" is the last module before the Final assessment in the Claude Academy course "Building with the Claude API". An introductory lesson carries the same name as the module. The remaining lessons are Parallelization workflows, Chaining workflows, Routing workflows, Agents and tools, Environment inspection, and Workflows vs agents. The module ends with the "Quiz on Agents and Workflows".